A family law clinic student finishes a draft and finds a line in capitals telling her to consult her professor first. She looks for a place to submit the draft for approval and finds none. Her clinic runs the Claude for Law School Clinics plugin in the "configurable flags" supervision mode. In that mode, outputs on flagged topics carry a supervision-flag label: `CHECK WITH [PROFESSOR] BEFORE SENDING` or `BEFORE FILING`. Review is informal, and there is no queue mechanism, so she raises the draft with the professor directly. The plugin does have a supervisor-review-queue skill, where a professor sees what is waiting and can approve, edit or return it, but it is optional and active only if the professor chose the formal review workflow.